**Handoff note: owning the Sign in with Claude signature verifier**

You are inheriting the module that verifies ID token signatures for our Sign in with Claude app. Here is what it does and which events can disturb it.

**Why it exists.** Our stack has no library that selects the signing key, which is the situation that manual verification is meant for. The module begins by fetching keys from the `jwks_uri` in the discovery document. It finishes by handing the chosen key to a cryptography library for our language, which checks the signature.

**Event 1: the keys rotate.** The module picks the key whose `kid` (key name) and `alg` (algorithm) both match the token's header. Matching one field is not enough. If nothing matches, it fetches the keys again, since rotation may have introduced a new one. If the fresh set has no match either, the token is rejected.

**Event 2: someone switches the app to RS256.** The Claude Console change takes effect within 2 minutes, and tokens issued meanwhile can carry either ES256 or RS256. Arrange for the module to accept both for that period. A verifier limited to one algorithm might reject a sign-in.

**Event 3: the service itself changes.** Signing in with Claude is a Beta Service. Endpoints, parameters and behavior can all change while the beta lasts, and it might not be suitable for production use. As prerelease software it falls under our agreement with Anthropic, such as the Commercial Terms of Service, and the Service Specific Terms.